Updating a Zoom Phone auto receptionist's policy and updating a policy subsetting both fall under one granular OAuth scope, `phone:update:auto_receptionist_policy`. Adding a subsetting takes `phone:write:auto_receptionist_policy`, deleting a subsetting takes `phone:delete:auto_receptionist_policy`, and getting the policy takes `phone:read:auto_receptionist_policy`. Every one of these must end in `:admin` or `:master`, for instance `phone:update:auto_receptionist_policy:master`. The partner-built Zoom plugin for Claude records these mappings in `granular-scopes.md`, where the shared resource name is `auto_receptionist_policy`.